Researching paid-search opportunities and competitor ads, planning campaigns for Google and Microsoft, and analyzing connected search advertising are combined in one agent that ships with the Adspirer Search Ads plugin for Claude. Changes go ahead only with explicit approval. Adspirer named the agent `adspirer-search-advertising-agent`.